**Why seat usage shows tokens but no cost in the Analytics API**

An agency that buys Claude for Government seats can find tokens and requests in its Analytics API reports with no estimated cost behind them. The seat price already pays for usage on Anthropic-managed tiers, so this beta API counts the tokens and requests from those tiers while giving them a cost contribution of `0`. Only usage on self-managed tiers raises the estimated cost, which the API reports in US cents in the `amount` field of rows from the `/cost` path.